`$client->beta->vaults->create` makes a new vault in Claude Managed Agents (beta) from the PHP SDK. A vault holds credentials for MCP servers. The call below gives the vault a `displayName` and a `metadata` array, whose `external_user_id` entry ties the vault to a user ID from the developer's own system. The returned object has an `id` with the prefix `vlt_`.

```php
$vault = $client->beta->vaults->create(
    displayName: 'Alice',
    metadata: ['external_user_id' => 'usr_abc123'],
);
echo $vault->id . "\n"; // "vlt_01ABC..."
```